**Q: I'm new to Claude Code. Near the top of my session there's a line that says something experimental "isn't available." What does it mean, and where do I find out why?**

If the line reads `Code Mode (experimental) isn't available`, Claude Code launched your session without Code Mode. That is the experimental, off-by-default feature where Claude writes JavaScript to make tool calls rather than requesting each call directly.

Read to the end of that same line, because the reason is printed right after the message. Running `/status` shows the reason as well. Reasons include things like an unsupported model, a gateway, an API key helper, or your organization's settings, and each has its own fix. Once you've made the change, start a new session so that Claude Code can launch with Code Mode.